**`state` and `disabled_reason`**

`state` on a Claude API organization webhook endpoint (beta header `webhooks-2026-10-07`) is either `enabled` or `disabled`. `disabled_reason` is a string that explains why Anthropic disabled the endpoint, and it is empty otherwise. A disabled endpoint still counts toward the limit of 32 organization webhook endpoints per organization.

```json
{
  "state": "enabled",
  "disabled_reason": ""
}
```